Every Friday afternoon, Priya, an engineering manager, types the same request into her team's channel and mentions @Claude to get a status write-up. When she is busy, she forgets, and the write-up never appears.

Claude Tag handles this with routines, which are pieces of recurring work that Claude runs on a schedule. Priya tells Claude once what the work is and when to run it. From then on Claude does not wait for a mention. It runs at the scheduled time and posts the results in the channel.

Her single message could read:

```
@Claude every Friday at 3pm, read this week's messages in this channel and post a short status digest as a bulleted list.
```

The digest then arrives each Friday whether or not Priya remembers it.